A systems administrator at an architecture practice keeps a sticky-note list of everything he thinks he must settle before Claude Enterprise goes live. The list has grown to thirty items in no order, and he cannot tell his manager what the big questions actually are.

Claude Academy's course "Deploying Claude Enterprise with Confidence" frames the rollout as five decisions that shape how Claude works for an organization:

1. Structure & Identity
2. Access
3. Governance
4. Spend
5. Visibility

The course treats these as the configuration decisions that determine whether Claude becomes infrastructure at a company. He can take the course to work through each of the five, and he can use the same five names when he explains the rollout to his manager.